# How to recover when Compose says `CMA_PG_USER` is missing

This procedure is for Docker Compose upgrades of self-hosted Claude Managed Agents. An upgrade involves two Compose directories, the old one and the new one. The script `keep-names.sh` records your database and volume names in `.env`. When those names are absent, Compose stops with:

```text
required variable CMA_PG_USER is missing a value
```

Typing the variable in yourself is risky. With only `CMA_PG_USER`, or with a wrong volume name, the stack comes up on an empty database. During an upgrade, add names by hand only if the script's error asks for them.

Use a terminal that is set up as it was for preparing the new release, and replace `<new-directory>` with the new Compose directory's full path.

1. Change to the old Compose directory and start the old stack, because the script reads the old containers:

   ```bash
   docker compose up -d
   ```

2. Run the script and copy the result over the new `.env`:

   ```bash
   sh "<new-directory>/keep-names.sh" && cp .env "<new-directory>/"
   ```

3. If the script failed or never ran the first time, copy your settings file too. A server without it starts on default settings and gives no warning.

   ```bash
   cp compose.config.yaml "<new-directory>/"
   ```

4. In every file that you overwrote, redo your edits for the new release.

5. Still in the old directory, continue with the upgrade step that starts the new release. That step stops the old stack first.

Should `keep-names.sh` or `cp` report an error while you prepare a release, follow the error's instructions, putting names in the old `.env` only on request. Then rerun those two commands alone from the old directory. Don't extract the archive again, because that would erase any fix to the new `docker-compose.yml`.